**SEP-3415: client handling of payloads before the LLM**

SEP-3415, the proposal for the Model Context Protocol (MCP) Events extension created 2026-10-05, places a SHOULD-level duty on clients. Before an event payload is presented to an LLM, the client SHOULD sanitize it or sandbox it. An event payload is the data a server delivers about something that happened upstream, such as a new email. The extension introduces no separate security model for this step, and clients follow the one that the MCP specification already defines for tool results.